**Ten minutes protected for student talk**

Ten minutes is the minimum for one phase of a math lesson, and it holds even for short warm-up-style requests, where the time has to come out of the other phases. During those minutes the plan needs a named way for students to talk to each other, such as Turn-and-Talk, Think-Pair-Share, partner compare or agree/disagree, along with discourse prompts that are specific, not generic. This protected phase is Discuss, as defined in the math guidance of the `k12-lesson-plan-creation` skill in Anthropic's k12-teacher-skills repository.